**We have three DNS names that all resolve to the same mail server. I assume any of them works as the SMTP host for self-hosted Claude Managed Agents?**

Resolving to the right machine isn't enough. The SMTP server's certificate has to match whatever you enter in `mail.host`, so choose a name that the certificate covers. If the certificate is for `smtp.example.com`, use that value rather than an alias that the certificate doesn't match. On Docker Compose, write the full hostname.

The certificate must also be one that your Managed Agents server trusts, and you can add your own certificate authority for that. After restarting, run the server's `check-mail` command, which sends a test email and reports whether the SMTP server accepted it.